**Getting help with tracing for a Claude API project**

Yuki is building a support tool on the Claude API and wants traces sent somewhere her team can inspect them. She has been piecing together setup steps from scattered notes and would prefer that her coding assistant walk through it with her.

Claude Code's `claude-api` skill fits the job. Version 2.1.301, released October 15, 2026, added OpenTelemetry tracing guidance to that skill. The guidance includes setting up trace destinations, the places traces are sent, with the `ant` CLI, a command-line tool.

In her project, Yuki opens Claude Code, invokes the skill and describes what she wants traced:

```
/claude-api
```

Because the tracing material arrived in 2.1.301, she first runs `claude --version` to confirm that her installation is at least that recent.